# Scenario: living on 0.16.x with Docker Compose, then upgrading again

Priya operates self-hosted Claude Managed Agents on Docker Compose and has to go back to a 0.16.x release after a troublesome upgrade. Her stack adds an egress Compose file and uses the custom project name `agents-prod`.

Before any Compose command, she prepares her terminal:

```bash
unset ANTHROPIC_BASE_URL ANTHROPIC_API_KEY ANTHROPIC_AUTH_TOKEN
export COMPOSE_FILE=docker-compose.yml:docker-compose.egress.yml
export COMPOSE_PROJECT_NAME=agents-prod
```

The `unset` line stops Compose from passing those three values to her server, which would use them for model calls. `COMPOSE_FILE` lists every file in the stack, the base `docker-compose.yml` included. If she had a `docker-compose.override.yml`, it would belong in the list too.

Once the old release is up, she keeps her clients stopped. She restarts the workers that she stopped earlier, and she would do the same for a port-forward. She then starts a session and asks the agent to run a command. It runs, so she starts the clients. Had it failed, her next move would have been to troubleshoot the deployment.

A colleague soon reports that an older session's files are absent from `/workspace`. This is expected, because 0.16.x and earlier releases don't mount session volumes, the on-disk storage behind `/workspace`. Priya copies the files from the volume, which is still on disk, and warns the team that anything newly written disappears when its sandbox stops.

When she plans the next upgrade, she sorts the sessions into two groups. Sessions that were archived, deleted, or lost in a restore have their volumes deleted by the upgrade, even with idle cleanup (the timed deletion of idle sessions' files) turned off, so she copies those volumes first. The remaining sessions get their `/workspace` files back as they stood before the rollback.